**Do MCP Interest Groups expire?**

*We've been running discussions for a long while. Is there a term limit or a date when the group automatically shuts down?*

There isn't. Under SEP-1302, a Model Context Protocol proposal created on 2025-08-05 and now a Final historical record, an Interest Group (IG, a discussion group that collects problems) is retired in only one case: community moderators or core+ maintainers decide that it is not meeting expectations. Those expectations are at least one substantive thread or conversation per month and/or a live meeting attended by 3 or more unaffiliated individuals. Because retirement depends on that decision, a successful IG lives on in perpetuity.